A market research firm wants a log of what its analysts had Claude look up on the web during Cowork sessions. In the exported transcripts, the developer finds a short bracketed notice where the list of search hits should be, and suspects the export is broken.

It is working as designed. The Compliance API messages endpoint for local sessions (sessions on users' machines, Claude Enterprise only) returns just the text portions of tool results. Non-text items inside a result, such as web search results or the output of the code execution tool, collapse into one entry of the form `[N non-text item(s) not shown]`. The `tool_result` block then has `truncated` set to `true`.

The matching `tool_use` block still comes back, with the search query or the code in its `input`, a JSON-encoded string. Parsing that field gives the firm its log of queries, without the hits.